**`updatedPermissions` and malformed allow rules in Claude Code**

`updatedPermissions` can come from three places in Claude Code: hooks, SDK hosts and `--permission-prompt-tool`. Claude Code 2.1.359 (January 5, 2027) changed how the allow rules inside it are handled. An allow rule was now skipped when two things were both true of it: it had no `ruleContent`, and it carried fields that Claude Code does not recognize.